Between agent sessions on a ferry-timetable app, the developer types a recap by hand: what got built, what broke, why the date library was swapped. Whenever the recap is skipped, the coding agent combs through the repository again and reopens settled choices.

Claude's memory tool stores files that persist across sessions, and its multisession development pattern moves this handoff into a progress log, a memory file tracking finished and upcoming work. Two habits make it function. Before a session ends, it updates the log with what was completed and what remains. The next session opens by reading the memory files.

Memory then acts as a recovery mechanism: each session resumes from the state that the last one recorded. The ferry project's state comes back without re-exploring the code base or retracing earlier decisions, and the handwritten recap is no longer the only link.